A reviewer looking over a pull request for a podcast show-notes generator asks whether the new code that lists and removes stored transcripts forgot an opt-in header. The author copied nothing like that and isn't sure.

Nothing is missing. The Claude Files API is out of beta, so its management methods in the TypeScript SDK are called on `client.files` with no beta header. What the reviewer should check is the package version: `@anthropic-ai/sdk` must be 0.119.0 or later.

```typescript
import Anthropic from "@anthropic-ai/sdk";

const client = new Anthropic();

for await (const f of client.files.list()) {
  console.log(f.id);
}
await client.files.delete("file_011CNha8iCJcU1wXNR6q4V8w");
```

The same applies to `retrieveMetadata` and `download`. Older code that sends `files-api-2025-04-14` dates from the beta and can be moved off that header. The Files API isn't offered on Amazon Bedrock or Google Vertex AI.